The maintainer of a company's payment service is nervous about automated fixes. He wants to know what a scanner would tell him about each problem, and whether it could change his code without his say.

With Anthropic's Claude Security, which scans using Claude Mythos 5.1, each finding comes with three things: the vulnerability, why it matters, and a recommended patch. The suggested fix is meant to maintain the code's existing structure and style.

On his second worry, the team keeps control of remediation, because every patch requires human review and approval. Anthropic also gives a direct warning: Claude can make mistakes, so proposed patches should always be reviewed before they are applied, especially for critical systems. For a service as important as his, the maintainer should read each Claude Security patch carefully before approving it.